**My understanding is that the Helium 10 plugin for Claude is aimed at brands already running on Helium 10, and that it saves you from exporting spreadsheets. Have I got that right?**

That matches how Helium 10's Claude marketplace listing describes it. The listing says the plugin is "Built for active brands with real account data across Research, Ads, and Commerce." It also presents the plugin as a way to make Helium 10 a native part of your Claude workflows, with no switching between dashboards and no exporting of files. In other words, the intended user is a brand with live Helium 10 account data who wants to work with it from Claude. An active Helium 10 Diamond plan is required.